Four scopes on one parent-level key, plus possibly a key per organization, make up the replacement when you move an older key to Centralized Management on admin.claude.com. The new key, which spans all organizations under the parent, gets `read:compliance_activities`, `read:compliance_user_data`, `read:compliance_org_data`, and `read:rbac_groups`. Each organization additionally needs its own `read:members` key if you want to read members, invites, or custom roles. This mapping applies when the key being replaced has the `read:org_audit` scope.